At a regional newsroom, a Claude-powered tool marks reader tips as breaking news or not. A revised prompt raises accuracy on the test set by two points, and the developer is ready to ship it until an editor asks whether it misses more real stories.

Accuracy alone cannot answer that. When two variants of a Claude app are compared, the one that wins on accuracy may have quietly traded recall (the share of real breaking tips caught) for precision (the share of flagged tips that are real), or shifted the false-positive rate. The eval report should give each confusion-matrix metric its own column: precision, recall, specificity, false-positive rate and accuracy. With both prompts laid out that way, the tradeoff is visible, and the editor decides whether missed stories or false alarms matter more to the newsroom.